**I copied my teammate's PHP thread code into Ruby and wrote `thread.send(...)`. What did I get wrong?**

The method name. Anthropic's Ruby SDK calls it `send_message`, while the PHP SDK calls it `send`. Both belong to the helper for message threads, the beta Messages API feature that keeps a Claude conversation on the server for a short time.

```php
$thread = $client->beta->messages->thread(...);
$thread->send([...]);
```

```ruby
thread = client.beta.messages.thread(...)
thread.send_message({...})
```

PHP passes the turn as an array and Ruby as a hash, with `...` standing for your values. Apart from spelling, the two helpers behave alike. Check your versions too: the helper arrived in PHP 1.2.0 and Ruby 2.2.0, and older releases don't have it.